**Sending one JSON field from AWS Secrets Manager through the Agent Proxy**

When a secret in AWS Secrets Manager holds a JSON object and only one string field should be sent, Claude Code's self-hosted Agent Proxy can select it with a `#<key>` suffix. The secret is identified by ARN, or by name, in which case `AWS_REGION` determines the region. Network access is either outbound port 443 to that region's Secrets Manager endpoint or a VPC endpoint for the service. In the secrets file entry, all of this is written in the `material` field as `aws-secretsmanager:<arn-or-name>`, with the suffix added when needed.